Seconds after halting a podcast-transcription agent, a developer realizes the alarm was false and reaches for the undo. On a self-hosted Claude Managed Agents server, the agent first reports `pausing`, and unpausing should wait until `status.type` reads `paused`, usually within 30 seconds. Lifting the pause earlier has two risks: a worker can execute a tool call that is still open although the client sent nothing, or the agent can reply to an older message. This Python SDK check can be rerun until the status changes:

```python
client = Anthropic()

agent = client.beta.agents.retrieve("agent_local_011CYm1BLqPXpQRk5khsSXrs")
print(agent.to_dict().get("status"))
```

Reaching `paused` doesn't close everything. Custom tool calls, and calls that are waiting for approval, can remain open at that point.